# What carries over: review, approval, and deletion compared

A customer's link to a Linked billing app and the spend cap on that link survive some events and not others. Linked billing is part of Claude Platform OAuth, a beta service. The cap, labeled "monthly spend limit" on the approval page, is set per customer and bounds what the app can bill that customer each month. It's required and limited to $50 USD while the app is **Testing**, **In review**, or **Not approved**. On a live app it's optional and has no practical maximum.

| Event | Existing links | Existing caps |
| --- | --- | --- |
| A live app's change goes to review | Kept | Kept, even above $50 USD or with no cap |
| Anthropic rejects that change | Kept | Kept, and testing cap rules continue |
| Anthropic approves that change | Kept | Kept, and testing cap rules end |
| The app is deleted | All removed | Not carried to a new app |

Deletion is the destructive row, and it's irreversible. Requests that bill a customer are refused, all OAuth tokens are revoked, and the client ID goes dead. To offer Linked billing afterward, you create another app, which has its own client ID and begins in testing, and every customer links again.

The Claude Console offers deletion in two places. On the app's **Settings** tab, save or discard unsaved changes, click **Delete app** under **Danger zone**, and confirm with **Delete app**. Alternatively, choose **Delete** from the app's row menu on the OAuth apps page. Tell customers in advance, because Anthropic sends them no email.

The review rows don't arise for organizations with invoiced billing, whose changes aren't reviewed.